The Anthropic Terraform provider (beta) is declared in the `required_providers` part of a `terraform` block. In an empty directory, create `main.tf` and give the provider the source address `anthropics/anthropic`:

```hcl
terraform {
  required_providers {
    anthropic = {
      source = "anthropics/anthropic"
    }
  }
}
```

Running `terraform init` afterward installs the provider from the Terraform Registry, ready to manage Claude Platform resources.